**Q: I know the C# side of a Zoom Video SDK WinForms app reasonably well. What is the C++/CLI wrapper doing behind it?**

Four things, in the flow described by the Zoom plugin's UI Integration Guide for Zoom Video SDK Windows (anthropics/knowledge-work-plugins):

1. It creates the native SDK with `CreateZoomVideoSDKObj()`.
2. It creates a `VideoPreviewHandler`, a native callback class holding `gcroot<ZoomSDKManager^>` as its reference to the managed wrapper.
3. It starts a Raw Data Pipe subscription, the rendering route in which the app renders frames itself.
4. On each `onRawDataFrameReceived` callback, it converts the frame from YUV to RGB and fires the `PreviewVideoReceived` event.

The C# form's handler for `PreviewVideoReceived` then receives the resulting bitmap.